# Size and rate limits on cross-session messages in Claude Code

A cross-session message is a message that Claude sends from one Claude Code session to another of your sessions. For sessions on the same machine, Claude Code refuses a send that is too long or that comes at the end of too rapid a burst. In both cases the receiving session gets nothing from that send, and the refusal appears in the sending session's tool result, with no banner in the terminal.

The size limit is 1,048,576 characters for the serialized message. The refusal states the actual size and the limit:

```text
Failed to send to api-worker: Message too large for cross-session delivery: the serialized message is 1,203,844 characters and the limit is 1,048,576. Shorten the message text — put bulk content in a file the recipient can read rather than in the message — or split it into smaller messages.
```

Sending the identical text again produces the same failure, so the message has to change. Claude can be asked to summarize it, to write the bulk content to a file and send the file's path, or to divide the content among several shorter messages.

The second refusal, `Too many messages to this session just now`, occurs when a quick burst of messages to one session reaches what that session's inbox accepts. It usually requires no action, because Claude batches the remaining content into one message or waits before sending more. A user who prompted the burst can ask Claude to combine what is left into a single message.

Older versions hid both failures. Before v2.1.235, Claude Code reported an oversized message as sent, and the receiving session dropped it unread. Before v2.1.236, sends beyond the recipient's rate limit were likewise reported as sent and dropped unread.